The QuickDesign skill (anthropics/claude-plugins-community) gives a structure for each segment prompt in a multi-segment Seedance 2.0 R2V (reference-to-video) video. The first-frame framing comes first. It is followed by an identity anchor, `@Image1`, then the scene or setting, with the "in the same exact setting" pin if location continuity matters. After that come an action line, quoted speech, and lighting/format. No camera-motion verbs are used, whether segments share the default framing or follow a cinematic progression.